**Configuration, repair and correction: three ways to change a Claude Enterprise MCP tunnel**

Operators of an MCP tunnel in Claude Enterprise run a tunnel stack on Kubernetes with Helm or on a Linux host with Docker Compose. The stack includes a tunnel client, which connects to the tunnel and receives its requests, a proxy, which connects to MCP servers, and a setup component, which can create the certificates. Changing such an install is not a single task, and three kinds of change are worth telling apart.

The first is configuration. Proxy settings and chart values are what configure the tunnel, so a question about how the install is tuned belongs with those two.

The second is setup repair, which takes one of two forms: running setup again, or revoking a certificate authority (CA) that nothing uses. A CA signs the server certificate that identifies the proxy to Anthropic. Unused CAs matter because a tunnel holds at most 2, and every CA certificate that isn't revoked counts, even an expired one. At that maximum, claude.ai shows "Limit of 2 certificates reached", or setup fails. The setup component adds, views and revokes CAs with a setup token, which an Owner or Primary Owner creates in claude.ai for 1 or 7 days and revokes after setup. An install that uses its own certificates needs no setup token.

The third is correction of a stored value. If setup recorded the wrong domain or the wrong ID, the remedy is to correct what it stored.

Suppose an operator has two complaints: setup fails because two CAs are on the tunnel, one of them unused, and the saved domain contains a typo. The first calls for a repair, and the second calls for correcting the stored domain.